**"Conflict" needs two changed sides**

The term conflict, as used for memory stores in Claude Managed Agents self-hosted sandboxes (beta), has three parts. It concerns one memory. That memory changed in the store and also in the sandbox's local copy. Both changes came after the previous sync, the step in which your worker downloads changed memories and uploads changed files. A deletion on either side qualifies as a change. When only one side changed, no conflict exists.